Building an equity research desk that reads SEC filings is the exercise in one of the Anthropic-run Code with Claude workshops. The agents run on Claude Managed Agents, use `edgartools` to read the filings, and are reached through a web console that the participant hosts. This workshop is called The Research Desk, and its files are under `research-desk/` in anthropics/cwc-workshops on GitHub. It is published as sample code, with no maintenance and no contributions accepted.